**Why five scenarios is the ceiling**

Past five scenarios, an agent body grows larger while giving no extra routing signal, so 5 is the upper limit for a Claude Code plugin agent. At the low end, 2 are required, typically an explicit request paired with a proactive trigger. The recommended count is 3-4, which adds one implicit or edge case to those two kinds. These numbers apply to the "When to invoke" bullets and are set by `triggering-examples.md` in the agent-development skill of Anthropic's plugin-dev plugin.